**Questions and answers: reviewing a termination memo written without a research connector**

*How does a reviewer know whether research tools were used?*
Anthropic's termination-review skill (employment-legal plugin, claude-for-legal repository) has Claude run a research-connector pre-flight before emitting the memo. The check looks for Westlaw, CourtListener or any firm-configured research MCP reachable in the session. If no connector returned results during the jurisdiction research, or none is configured, that goes in the **Sources:** line of the reviewer note.

*Is there a warning at the top of the memo?*
No. The skill prohibits a standalone banner above the memo. The per-citation `[model knowledge — verify]` tags, which mark citations recalled from training data, stay inline.

*Which citations should be spot-checked first?*
The skill lists the highest-fabrication topics in termination-law memos as final-pay timing; group/individual distinctions under OWBPA, the federal law on releases by employees 40 or over; state-specific NDA and non-disparagement rules (CA SB 331 is its example); and NLRB positions (its example is McLaren Macomb).

*What makes final pay a matter for research?*
By the skill's account, timing varies widely by state, often depends on whether the person was terminated or resigned, and may come with waiting-time or late-pay penalties. Accrued paid time off is jurisdiction-dependent too, and a payout rule can interact with accrual caps or use-it-or-lose-it policies.

*Where do the NDA rules come up in the review?*
They are one of three limits checked against the release. Federal or state law may restrict non-disclosure or non-disparagement clauses relating to sexual harassment, discrimination or other protected categories. The other two are state-specific waiver restrictions, under which some states limit what can be released or demand particular language, and separation-agreement rules on NLRA-protected activity.